A message came back, an error occurred, the request was canceled, or it expired and must be sent again: each request processed asynchronously by the Claude API's Message Batches API lands in one of these states. Their string values are `"succeeded"`, `"errored"` (either a validation or a server error), `"canceled"` and `"expired"`. Python code using the Anthropic SDK finds the value at `result.result.type` and can tally it.

```python
tally = {}
for result in client.messages.batches.results(message_batch.id):
    kind = result.result.type
    tally[kind] = tally.get(kind, 0) + 1
```